**Labeling nice-to-haves and rare edge cases in an MCP SDK**

Improvements that would merely be nice to have, and edge cases that occur rarely, sit at the bottom of the priority scale in Model Context Protocol (MCP) SDK repositories. They rank under moderate issues and valuable feature requests, which get `P2`. Priority is assigned only when an issue is actionable, so an actionable nice-to-have or rare edge case is the one that maintainers label `P3`.